The `workspace_id` field of the `platform_memory_created` activity, which the Claude Compliance API returns from `GET /v1/compliance/activities` when an agent memory document is created, is the tagged ID of the workspace the request was scoped to, for example "wrkspc_01HX...". It is optional and can be null. For organization-scoped credentials, it is the organization's default workspace. When the memory store is account-scoped, the value may differ from the workspace the store was created in.